**`com.anthropic.claudefordesktop` preference domain (macOS)**

`com.anthropic.claudefordesktop` is the macOS preference domain for the Claude Desktop policy, the settings that a device management tool installs on each computer. For a Claude Enterprise organization preparing Cowork (local mode) for the HIPAA configuration, Anthropic's sample adds four keys to a configuration profile for this domain:

```xml
<key>forceLoginOrgUUID</key>
<string>xxxxxxxx-xxxx-xxxx-xxxx-xxxxxxxxxxxx</string>
<key>isLocalDevMcpEnabled</key>
<string>false</string>
<key>isDesktopExtensionEnabled</key>
<string>false</string>
<key>otlpContentCapture</key>
<string>[]</string>
```

The sample writes every value as a string, including `false` and `[]`. The `x` placeholder stands for the organization ID.